**Auction replies arrive late, and the logs are clean**

An online auction house chose the quicker response option for an agent that answers bidders, with the model served through Microsoft Foundry. Since upgrading self-hosted Claude Managed Agents from 0.16.0 to 0.20.0, replies lag and nothing reports a failure.

That option is fast mode. After an upgrade from 0.16.0 or earlier, agents can drop to standard speed with no error if they use fast mode with Claude Opus 4.8, or with any model on Amazon Bedrock, Microsoft Foundry, or a `bedrock-invoke` model gateway.

Such agents must be updated to meet the requirements for fast mode. Until then, existing agents keep running at standard speed, one can't be saved with fast mode, and a session's model can't be overridden with fast mode. A per-session override therefore won't restore the auction agent's speed.